Rosa administers developer laptops and published a short list of network domains for Claude Code. She expected the list to be final, yet an engineer's own entry was added to it.

She is using managed settings, which the platform team deploys via mobile device management (MDM) or the admin console. An engineer's settings files, project files, and `--settings` values can't override a value set there. Lists differ: Claude Code normally adds entries from an engineer's own settings to a managed list. Separate keys stop those entries from widening the managed permission rules, network domains, readable paths, and MCP server list:

```json
{
  "allowManagedPermissionRulesOnly": true,
  "sandbox": {
    "network": { "allowManagedDomainsOnly": true },
    "filesystem": { "allowManagedReadPathsOnly": true }
  },
  "allowManagedMcpServersOnly": true
}
```

Rosa sets these keys in the managed settings alongside the lists themselves. How the settings are delivered also matters and has its own limits.